**MCP extensions and the Tasks extension**

Extensions are optional additions that build on the core Model Context Protocol (MCP), supported alongside the primitives that servers and clients expose. The Tasks extension is one example. It lets an MCP server return a durable handle for a long-running request. The client can then poll for the request's status and retrieve the result later.